**Checklist before my first request for cost by chat and session tag?**

For a Usage and Cost Analytics API report that includes chat and session tags, which is in beta for eligible Claude Enterprise organizations, you need four things:

- Access to the reports
- A tag key, such as `cost_code`
- An Analytics API key
- A tag that members can add to chats and sessions

The first three are the same prerequisites as for a report by project tag. The fourth is specific to this report: an owner allows it through the tag's **Chats and sessions** setting in claude.ai. Tagged projects aren't on the list, because they are optional.